A training coordinator at a manufacturing firm runs dozens of Zoom sessions a month. She wants an internal app to show who attended each one and how people answered the polls, and her developer needs to know which permission to request.

The answer is `report:read:admin`, a classic Zoom OAuth scope (a named permission an app requests). The classic scopes reference in the oauth skill of the Zoom plugin, in the GitHub repository anthropics/knowledge-work-plugins, describes it as "View report data". Its meeting-related APIs are:

- Get meeting reports
- Get meeting detail reports
- Get meeting participant reports
- Get meeting poll reports
- Get meeting Q&A report
- Get meeting survey report
- Get a meeting activities report
- Get history meeting and webinar list

Attendance comes under the participant reports and poll answers under the poll reports, so one scope serves both of her needs.